Priya maintains a search tool for her company's legal archive, and a broad query can pull back hundreds of pages of contract text in one response. Her colleagues will reach the archive from claude.ai and Claude Desktop, so she wants to know how much text one response may hold.

Her tool lives in an MCP server, the service that gives Claude access to a product or data and that Claude users see as a connector. In claude.ai and Claude Desktop, the maximum size of a tool result from such a server is about 150,000 characters. Priya should design the search tool so that each result stays within that figure. The limit is counted in characters and applies to those two hosted surfaces. Claude Code uses a separate limit of 25,000 tokens, configurable with `MAX_MCP_OUTPUT_TOKENS`.